After adding a rule about oversized sign-up bonuses, a data engineer plans to run it against the facts she extracted from an ad earlier that morning. Those stored facts contain nothing about the bonus size.

In the Python pipeline of the Claude Cookbook guide "Content policy enforcement with Claude", a new ruleset version can add a derived field, a judgment that Claude makes during extraction. Extractions made before that version lack the judgment, so the content has to be extracted again with the new version's derived fields before it is evaluated:

```python
fields_v2 = extract_fields(submission, schema, active_v2["derived_fields"], image_path=img_path)
context = {"country": "US", "state": "NJ", "channel": "display", "advertiser_tier": "managed"}
print(evaluate(active_v2["rules"], fields_v2, context).explain())
```

The extraction costs one Claude call, and `evaluate` calls no model. In the guide's run on a synthetic $1,500 sportsbook ad, `custom_signup_bonus_over_1000_nj_block` fired for New Jersey and the decision was BLOCK.